Comparing traffic from two copies of a Python flashcard generator, an engineer sees a bearer token on requests from her laptop and AWS-signed requests from the server. The code is identical, and neither copy passes credentials to `AnthropicAWS`, the beta client for Claude Platform on AWS.

The authentication method follows from the credential source that the client resolves:

| Source | Request is authenticated with |
| --- | --- |
| `api_key` argument | `Authorization: Bearer` header |
| `aws_access_key` + `aws_secret_key` | AWS SigV4 signing |
| `aws_profile` | AWS SigV4 signing with the named profile |
| `ANTHROPIC_AWS_API_KEY` variable | `Authorization: Bearer` header |
| Default AWS credential provider chain | AWS SigV4 signing |

Her laptop has `ANTHROPIC_AWS_API_KEY` exported, which ranks above the default chain. The server lacks it and falls through to the chain, so its requests use SigV4 (Signature Version 4).